**Version and beta headers for Update Agent**

`anthropic-version`, `anthropic-beta` and `Content-Type` keep the same values wherever a Managed Agents Update Agent request is sent. The direct Claude API, Claude Platform on AWS and Google Cloud (Anthropic managed) requests all include:

```bash
-H 'Content-Type: application/json' \
-H 'anthropic-version: 2026-10-21' \
-H 'anthropic-beta: managed-agents-2026-04-01'
```

They declare a JSON body, the API version, and the Managed Agents beta.